**Q: Which chain does `design-space-explore` belong to in the Claude for Manufacturing plugin? I can't find it listed in one.**

It isn't part of any named chain. The `design-space-explore` skill, which generates batches of CAD variants in Autodesk Fusion, stands outside the chains but feeds the `trade-study-report` skill directly. One skill produces and the other consumes: `design-space-explore` creates the variants and a manifest describing them, an analysis tool or a person evaluates them, and `trade-study-report` consumes the returned results. The skill's own definition compares this to the producer-consumer relationship that `breakdown-diagnosis` has with `daily-production-report` in Chain 4. The plugin is a reference implementation in the `anthropics/claude-plugins-official` repository and is not actively maintained.